**Why does Claude Platform put some capabilities behind a header instead of just enabling them?**

Those are beta headers, and their purpose is early access. Sending one lets you use experimental features and new model capabilities ahead of the point when they join the standard API. Interleaved thinking, which is Claude's reasoning between tool calls, offers a concrete case. On the Messages API, Claude Haiku 4.5 and Claude Opus 4.5 require the beta header `interleaved-thinking-2025-05-14` for it, and even then those two models interleave only in combination with extended thinking, which is deprecated.